`strict: true` is the setting on tools that turns on strict tool use in the Claude API. Strict tool use runs through the same grammar pipeline as structured outputs, the feature that makes Claude's response follow a JSON schema, and so the same qualified zero data retention (ZDR) terms cover it. Prompts and Claude's outputs are not stored. Nothing but the JSON schema is cached, for up to 24 hours since last use, and restrictions apply to Covered Models.